Ten years of traveller reviews no longer fit in the memory of a trip-planning site's search server, and the team is debating whether to delete the oldest ones. Each review is stored as an embedding, a list of numbers that captures meaning, from Voyage AI by MongoDB. Anthropic offers no embedding model of its own.

Quantization shrinks those vectors without removing any reviews. It converts high-precision values, such as 32-bit floats, into a lower-precision format, and it is requested through Voyage AI's `output_dtype` parameter. Storage, memory and cost fall by 4x with 8-bit integers (`int8` or `uint8`) and by 32x with 1-bit values (`binary` or `ubinary`).

Only supported models accept each type; the "Create text embeddings" reference of the Atlas Embedding and Reranking API lists them. The default, `float`, gives the highest retrieval accuracy.